**Leaving raw search and fetch results out of a Messages API response**

When Claude runs `web_search` and `web_fetch` from code in the code execution sandbox, their results can remain there instead of being returned in the API response. An agent loop then sends back only the other content: thinking, text, `server_tool_use`, code-execution results, and compaction. In Python these can be round-tripped with `model_dump()`. The behavior comes from one field added to both the search and fetch tool definitions, `"response_inclusion": "excluded"`.